**Fixing a `.spec.replicas` conflict while enabling the egress gateway**

A conflict over `.spec.replicas` can halt the Helm upgrade that turns on the sandboxes' side of the egress gateway (`cma-egress`, the sandboxes' internet proxy) in a Kubernetes deployment of self-hosted Claude Managed Agents. The remedy has two parts: set the `cma-dispatcher` deployment to a single replica, then rerun the same upgrade of the `cma` release, which applies the `egress` values in `cma-values.yaml`.

```bash
kubectl -n cma scale deployment cma-dispatcher --replicas=1
helm upgrade cma kubernetes/chart --namespace cma -f cma-values.yaml --wait
```